A market-research tool starts long report jobs on Claude Managed Agents. Its backend asks for news every thirty seconds so that it can email users about progress. The developer would rather have her server told when something happens.

Webhooks in Claude Managed Agents suit this goal, and they involve two tasks. The first is registering an endpoint, the address on her server that receives deliveries. The second is verifying HMAC signatures, which are keyed hashes used to check that a message is authentic. Her handler should verify the signature before it acts on a request and sends any email.

She also needs to confirm that the events she cares about are among the supported event types, and to design the handler around the delivery semantics. Registration, signature verification, event types and delivery are all described at `https://platform.claude.com/docs/en/managed-agents/webhooks.md`.